**Refreshing the gateway image when AWS rotates its CA**

When AWS rotates its certificate authority, re-running `setup.sh` alone does not bring fresh certificates into a Claude apps gateway image built from the `examples/gateway/aws` example. The script fetches the certificate file only if it is absent, so the old copy stays in use while it remains in the build context. Two actions fix this: remove that copy, then rebuild with a new image tag. The file to remove is the RDS certificate bundle.